**When a fund gets flagged in Claude for Financial Advisors output, whose opinion is that? And what's the dagger?**

It is the connected platform's finding, and the plugin's fund-health rules (`partials/rules/fund-health.md`) describe it as a finding about the holdings as they stand. Fund health here means the health flags a third-party platform puts on the funds in a portfolio, along with the fund ideas beside them.

The rules instruct Claude to report this content attributed to the platform. Each flag carries the † mark, and one line beneath states two things: that the platform flagged it, and that it is not a recommendation.